# What an LLM gateway gives an organization that uses Claude Code

An LLM gateway sits between Claude Code and the model provider and forwards Claude Code's model requests upstream. An organization that already runs a gateway product can route Claude Code through it instead of using Claude apps gateway. No particular vendor is required, because any gateway that exposes a supported API format works.

The value of a gateway comes from centralization. It gives the organization one place to manage five concerns:

1. **Credentials.** The provider key stays on the server side. Developers hold gateway credentials in its place.
2. **Usage tracking.** Consumption can be attributed to a developer or a team, whichever provider served the request.
3. **Cost controls.** Budgets and rate limits are enforced at a single point.
4. **Audit logging.** Every model request can be logged for compliance.
5. **Provider switching.** The provider is changed in the gateway's configuration, and developer machines are left untouched.

The first four benefits don't depend on what sits behind the gateway. They hold when the upstream is Anthropic's API, and they hold when the upstream is a cloud provider.

Provider switching is the exception, and it carries an extra condition. Changing providers without reconfiguring developer machines works only if the gateway exposes a single Anthropic-format endpoint regardless of the upstream. When a gateway exposes a provider's own format, the Claude Code client configuration is tied to that provider, and both what Claude Code sends and the defaults it applies change.